**How to locate fields on a scanned PDF form**

Some PDF forms are scanned or image-based, and structure extraction finds no usable text labels in them; all their text may show as "(cid:X)" patterns, for example. For these, the FORMS.md file of the pdf skill in anthropics/skills gives Claude a fallback called Approach B, Visual Estimation. It has five steps.

1. **Convert the PDF to images.**
   `python scripts/convert_pdf_to_images.py <input.pdf> <images_dir/>`

2. **Make rough estimates.** Examine each page image and note approximate pixel positions for the field labels, the entry areas (lines, boxes or blank spaces for text) and the checkboxes. Precision is not needed yet.

3. **Refine by zooming.** FORMS.md marks this step as critical for accuracy. For each field, crop a region around the estimated position with ImageMagick:
   ```bash
   magick <page_image> -crop <width>x<height>+<x>+<y> +repage <crop_output.png>
   ```
   Where the `magick` command isn't available, try `convert` with the same arguments.

4. **Create fields.json.** This file lists each field's label box, entry box and text. Fill it with the refined image coordinates from the zoomed crops.

5. **Validate the bounding boxes.**
   `python scripts/check_bounding_boxes.py fields.json`
   This check reports intersecting boxes and entry boxes too small for the font size. Correct whatever it reports before filling the form.

The last step is shared with Approach A, the structure-based method used when the extraction does find text labels. Both approaches run the same script before any text is added to the PDF.